The `/plugin` command in Claude Code gained a new note in version 2.1.296, released October 9, 2026. The note appears on a plugin whose hooks are left out because a different enabled plugin has the same name. It makes the name clash visible on the plugin that is affected by it.